A store owner should know how large a listing problem is before any product copy changes. For that reason, scoring comes first and covers the whole catalog, and no writing begins until that scan is done. This order of work is an instruction to Claude in the catalog refresh, the bulk pass that grades, rewrites and updates product listings in the `seo-ai-visibility` skill of Anthropic's Small Business plugin.